**Q: Isn't Claude Cowork basically a developer tool that you run from the terminal?**

No, that description fits Claude Code. Anthropic's Claude product matrix, a table in the Claude Cowork product guide that compares Chat, Claude Code and Cowork, says that Cowork runs in the Claude desktop app. Its primary users are knowledge workers, and the matrix names analysts, PMs, operators, researchers, marketers and lawyers. Cowork is described as best for "Cross-app knowledge work that touches files and multiple tools." The terminal and the IDE are where the same matrix places Claude Code, whose primary users are developers.